**A developer at one of our customers asked whether she can click through the Linked billing approval herself. Does it depend on her title?**

What matters is her role inside the customer's Claude organization. In Linked billing (Claude Platform OAuth, currently in beta), approving your app so that you can bill Claude API requests to that organization takes a person with the Admin or Billing role there. If she holds neither role, someone who does has to approve instead. Put this requirement in your product before real customers start linking, so the right person starts the flow. The same rule covers your own testing: the test user who approves for your second organization needs Admin or Billing in it, and must be on the app's **Test users** list until the app is live.